**Protecting a folder from changes on a remote host**

A folder that must never change during Claude Desktop SSH remote sessions needs host file permissions that stop the SSH user from writing to it. Claude Desktop's policy offers a narrower control, which restrains only Claude's actions through Claude Code and leaves the SSH user and other programs on that account unaffected. From version 2.31226.0, on Linux and macOS hosts, it denies edits under a path through permission rules; before that version the folder is merely allowed. The control is `mode` set to `ro` on an `allowedWorkspaceFolders` entry.